"Distinguish severity" is a reporting instruction to Claude in `audit.md`, part of the eval-audit-and-sweep skill in Anthropic's cwc-workshops GitHub repository. It splits eval audit findings into two groups. Group (a), which leads the report, holds issues likely to make the numbers actively misleading: infra errors scored as model failures, "no answer" conflated with "negative answer," ground truth the agent can reach, a non-deterministic judge, retries folded into latency. Group (b) holds issues that add noise or limit generality without flipping conclusions, such as a smallish dataset, a missing human baseline or a saturated item or two.